**Compliance API keys after the move from Claude for Government Web**

Compliance API keys from Claude for Government Web don't carry over when an agency moves to Claude Desktop connected to Claude for Government. An administrator creates a new key in the Claude for Government admin portal and points the agency's SIEM or log tool at the new address. A tool that stays on the old address misses new events and may show no error. The event types and request parameters are also different from those of the web app.